Before a long flight, Dmitri, a freelance backend developer, sets up automatic security checks for the code Claude writes. Later he notices a new folder in his home directory and wonders whether it is safe, and what the setup needed from the network.

The folder belongs to the Claude Code security-guidance plugin. On its first run the plugin creates a Python virtual environment, an isolated place for packages, under `~/.claude/security/`. It then installs the Claude Agent SDK into that environment. This step requires two things: `pip` and network access.

Dmitri should therefore let the plugin's first run happen while he is online with `pip` available. If that install fails, the commit review on first-party authentication drops to a single-shot review, and on third-party providers such as Amazon Bedrock the model-backed reviews skip.